Some gateways expect a short-lived token in an extra HTTP header. Claude Code v2.1.341 and later can produce such headers by running your own command and reading a JSON object of string values from its output, for example `{"X-Workspace-Token": "abc123"}`. The setting that names the command is `customHeadersHelper`. Two kinds of session disregard the key: those whose provider comes from the Enterprise Admin Console, and those whose provider comes from Claude Desktop's configuration.